On her WSL2 machine, Ines keeps dotfiles in one folder and symlinks `~/.gitconfig` to it. After she restricted what Claude's shell commands can read, git seems to have forgotten her settings.

The cause lies in how Claude Code treats git configuration when sandboxing is on and `permissions.blockReadsOutsideWorkingDirectories` (v2.1.257 or later) is `true`. Claude Code normally re-opens global git configuration files to sandboxed commands, but on Linux and WSL2 a configuration file that is a symlink can remain unreadable at its own path. In that case `git` runs without it.

A second rule can produce similar symptoms. Claude Code evaluates every file on its own. If a file sits somewhere a sandboxed command can write, whether directly or through a symlink, Claude Code does not re-open the files it names, such as those listed under `[include]`.